**Sending Claude Code's pull request links to an internal review tool**

A team that reviews code in its own internal tool may want the pull request links in Claude Code to lead there rather than to github.com. The setting that redirects them is `prUrlTemplate`. All four kinds of settings file accept it, so a project can put it in `.claude/settings.json`, a person can keep it in user or local settings, and an organization can deploy it through managed settings.